The request body, not a header, is where the beta identifier belongs for one particular way of calling Claude on Amazon Bedrock. A developer who wants Claude to summarize a conversation at a moment the app picks includes `compact-2026-09-04` in the body of the call. This applies to `bedrock-runtime`, where on-demand compaction is in beta and is accessed with the InvokeModel API.